"Wrong Sample Rate" is one of the common issues in the Zoom plugin's "Send Raw Audio" example for the Zoom Video SDK on Windows. It happens when audio is prepared at 44100 Hz while the SDK requires 32000 Hz. The fix is to always use 32000 Hz, for instance through FFmpeg's sample-rate flag:

```cmd
ffmpeg -ar 32000 ...  # Not 44100!
```